**Q: I don't work with expense reports. What other jobs suit having Claude call tools from its own code?**

Programmatic Tool Calling (PTC), in which Claude writes code that calls tools and processes results in the Claude API's code execution environment, adapts to several kinds of work:

- Financial data analysis and reporting with sequential lookups
- Multi-entity health checks that depend on initial scan results
- Large file processing with metadata, such as CSV, JSON and XML parsing
- Database query result aggregation with follow-up queries
- Batch API operations with conditional logic based on initial results

These jobs involve bulky data that code can reduce, later calls that depend on earlier results, or both. In each case the tools should be safe for repeated execution without human oversight.